# Troubleshooting: webhook events went missing after an MCP server restart

**Applies to:** webhook delivery in the MCP Events extension (SEP-3415, created 2026-10-05, status Final).

**Symptom.** POSTs stopped when the server restarted, resumed later, and events from the interval never arrived.

**Why deliveries paused.** A server that grants short lifetimes (TTLs) is allowed to keep subscription state only in memory: event name, arguments, callback URL, secret and derived `id`. A restart wipes it, and the client restores it at its next refresh. This works because `events/subscribe` is idempotent within the caller's subscription scope. When the key matches an existing subscription, the server resets the TTL and updates mutable fields in place. When the subscription has expired or was lost, the server builds a fresh one from the cursor in the request.

**Check 1: which cursor did the refresh carry?** The cursor is an opaque position that the client owns, and the server does not keep a per-subscription position across restarts. Sending `null` tells the server to begin from now, so nothing is replayed. The fix is one rule: save the most recently received cursor, whether it came in a delivery payload or in a subscribe or refresh response, and supply it on every refresh. That is harmless on a live subscription, where the server treats it as a no-op and delivery continues. After a lapse or restart it marks the replay point.

**Check 2: can the event type replay?** A non-null cursor is honored when a durable upstream backs the event type, and the gap is then recovered. Emit-only event types lose the events from the gap regardless of what the client sends.